Format decides which of two Anthropic repositories an example belongs in: claude-cookbooks keeps the notebook demos, and claude-quickstarts is where runnable apps belong. This division explains why one Claude Managed Agents example changed repositories. Because it is an app that a developer runs and not a notebook, the example left `managed_agents/roadtrip_planner` in claude-cookbooks for claude-quickstarts. That example is the road trip planner.